**`src/anthropic/lib/`**

`src/anthropic/lib/` holds the hand-written code of the Anthropic Python SDK, most of which is otherwise generated from the OpenAPI spec. The SDK's CLAUDE.md contributor guide lists seven helper packages and four shared modules in it:

```
helper packages:  streaming/  tools/  credentials/  environments/
                  middleware/  sessions/  _parse/
shared modules:   _files.py  _retry.py  _scoped_client.py
                  _stainless_helpers.py
```